# Which cloud platform client do I need in the Anthropic Rust SDK?

Each cloud platform has its own client in the Anthropic Rust SDK, which is in beta. Two steps get you one: enable the platform's Cargo feature with `cargo add anthropic --features <feature>`, and import its module from `anthropic::platforms`.

**If you are on Amazon's cloud,** there are three choices and two features. Amazon Bedrock has two clients that share the `bedrock` feature. Pick the `bedrock_mantle` module for `bedrock-mantle`, or the `bedrock` module for `bedrock-runtime`. Claude Platform on AWS stands apart from both, with `aws` as the name of its feature and of its module.

**If you are on Google Cloud,** ask who manages the offering. Claude Models on Google Cloud (Google managed) goes with `vertex`, as feature and as module. Claude Models on Google Cloud (Anthropic managed) needs the `google-cloud` feature and the `google_cloud` module. Note the hyphen in the feature name and the underscore in the module name.

**If you are on Microsoft Foundry,** use `foundry` for both.

Suppose a team settles on the Google managed offering. It enables the feature:

```bash
cargo add anthropic --features vertex
```

It then builds the client from the module's own `ClientBuilder`, giving a region and a project:

```rust
use anthropic::platforms::vertex;

#[tokio::main]
async fn main() -> anthropic::Result<()> {
    let client = vertex::ClientBuilder::from_env()
        .region("global")
        .project("my-project")
        .build()?;
    Ok(())
}
```

The builder in this program is `vertex::ClientBuilder`, taken from the platform module, whereas the top-level `anthropic::ClientBuilder` is the one used to configure the general client.